"End users" has a specific meaning when a company checks eligibility for zero data retention (ZDR) on Claude Platform: the people outside the company who use its product or service. The term differs from "end customers," the customers to whom the company offers ZDR. What matters about end users is whether they can direct or prompt the model. When they can't, the company classifies each offering in its product.